**Decision guide: matching a storage problem to the `storage-optimizer` skill**

A developer whose Solidity contract pays too much for storage can check the problem against what the `storage-optimizer` skill claims to do. The skill is part of Solidity Workbench, a Claude marketplace plugin (claude.com/marketplace/plugins/solidity-workbench) that supplies Solidity skills for coding agents. The entries below follow the plugin's marketplace listing, which measures storage in slots of 256 bits.

| Situation in the contract | Technique that the listing describes |
|---|---|
| The fields of a struct are spread over more slots than they need | Packing the struct fields into fewer 256-bit slots |
| Exact packing is not enough | Quantizing `uint256` values with `uint-quantization-lib` |
| Slots have been freed | Reusing the freed slots |

**Reading the table.** The first two rows come from the description of `storage-optimizer`, and they are linked. Quantization with `uint-quantization-lib` is tied to a specific condition, namely that exact packing falls short, and the values that it acts on are of type `uint256`.

The third row reflects the listing's summary of what it calls Solidity Storage Optimizer. That summary names two routes to a lower storage cost: using fewer slots for each record, and reusing slots once they are freed.

**When the plugin fits.** Solidity Workbench is relevant when a coding agent is working on Solidity code and the goal is to cut what the contract pays for storage, which is the outcome that the listing claims for the skill.